**Managed MCP servers: adding Box for Claude Desktop on third-party inference**

**Managed MCP servers** is the list in the Enterprise Admin Console where an admin adds the Box server for Claude Desktop on third-party inference. The console opens from claude.ai → **Organization settings**, and the list is on the **Connectors** page under **Desktop 3P**. The admin clicks **Add → Blank**, fills in the entry with the Box server's details, and finishes by clicking **Save changes**.